**Where to put tool output in a Messages API request**

Output from a tool shouldn't be copied into a `system` prompt or a plain user `text` block; its place is a `tool_result` block. None of it deserves trust either, whether it is the immediate answer to a call, the outcome delivered minutes afterward, or something a different tool returned in the meantime. Following both rules reduces, but doesn't end, the danger of prompt injection for applications using Claude's async tools, which let a slow call's result be sent later.